A product manager at a language-learning app is preparing a quarterly update. An engineer's plan estimates that reusing repeated input and moving overnight jobs could cut Claude API spend by up to 40%, and the manager drafts a slide titled "Costs cut 40%".

Those two changes are prompt caching and batch processing, and the 40% is a savings ceiling: an upper estimate used to decide which changes deserve attention. Expected savings and ceilings are planning numbers, not results. Anthropic's published figures behind such estimates are directional rather than guarantees. The results are the measurements taken when each change is validated. With an eval (a test of output quality) in place, the engineer makes one change at a time, runs it against the eval, and keeps or reverts it. Those runs cost real money and need approval first. The slide then reports the measured savings.